**Kubernetes NetworkPolicy as the only control on a browser pod**

A Kubernetes NetworkPolicy, like a cloud firewall, is enforced outside the browser's container, so loopback within that container is hidden from it. If rules of this kind are all you have for a session of the browser toolset (beta, Anthropic Python and TypeScript SDKs), a page Claude visits can reach whatever is listening on loopback. A DevTools port is one such listener. It displays the browser's open tabs together with the address that controls each tab.